`z.tuple([...])`, `z.union([...])` and `.nullish()` are the zod constructs that the contracts `verify` skill in anthropics/healthcare warns about, grouped as two idioms that silently emit draft-07 JSON Schema where the documents server's tools need draft 2020-12. A tuple yields array-form `items`. A union or `.nullish()` on primitives yields `type: [...]`. The skill gives a replacement for each:

```
z.tuple([...])                -> z.array().length(n)
z.union([...]) / .nullish()   -> .optional() or one type (on primitives)
```